Months ago, someone on a customer-support team added a convenience to their Claude eval harness: when a case fails, it runs once more, and the case counts as passed if either try succeeds. Now the team is testing a lower effort setting to save money, and its pass rate looks as good as the original's.

That scoring rule should be turned off. In a Claude cost-reduction eval, auto-retry scoring that passes a case on either attempt is disabled before any arm's result is believed. An arm is one configuration under comparison. With either-attempt scoring, a case that failed once can still appear as a pass.

The step belongs with the other wiring checks: recording the model id from the response and confirming that usage fields exist per case. The team disables the retry scoring and reruns both arms before comparing them.